**Q: Weird one. I uploaded a file, mounted it in a Claude Managed Agents session, and `session.resources[0].file_id` isn't the ID I passed in. Did the API pick up the wrong file?**

It mounted the right file. Session creation makes a session-scoped copy of what you uploaded, and that copy has its own ID. In the TypeScript SDK:

```ts
const uploaded = await client.beta.files.upload({ file })
const session = await client.beta.sessions.create({
  /* ... */
  resources: [{ type: 'file', file_id: uploaded.id, mount_path: '/data.csv' }],
})
// session.resources[0].file_id !== uploaded.id
```

`uploaded.id` names the original, and `session.resources[0].file_id` names the copy that belongs to the session. Code that matches the two by equality will find no match. Their lifetimes differ too: the copy is garbage-collected with the session, while the original stays until you delete it.